Marta runs IT for a regional freight company and has three aging systems: one needs a newer runtime, one must move to another language while it keeps serving customers, and one needs a fresh design. She wants to know whether one tool covers all three.

The code-modernization plugin for Claude Code, in Anthropic's `claude-plugins-official` marketplace, has a build command for each case:

```
modernize-uplift <name> [source-version] [target-version]
modernize-transform <name> [module] [target-stack]
modernize-reimagine <name> [target-vision]
```

Uplift keeps the same technology on a newer version. Transform moves to a new technology one module at a time while the old system keeps running. Reimagine rebuilds on a new architecture. `<name>` is a short label she chooses for each system. She does not have to pick unaided: the plan, which `modernize-brief` writes and she approves before anything is built, recommends one.